**`"Bash"` in `allowed_tools` for a production vulnerability agent**

Adding `"Bash"` to `allowed_tools` is the change a production version of the Claude Cookbook vulnerability detection agent would make. With that tool, the agent can compile the C target with `-fsanitize=address` and confirm each crash it finds. In the Python Claude Agent SDK, the tool list of `ClaudeAgentOptions` would then read:

```python
allowed_tools=["Read", "Grep", "Glob", "Bash"]
```

Such a setup belongs inside a locked-down container. The notebook therefore stays read-only and passes `disallowed_tools=["Bash"]` to its find agent.